**Two ways to sign in a worker on AWS**

A game studio's asset-conversion agent is about to get a machine that executes its tools. The studio uses Claude Platform on AWS, and the lead developer asks what secret or identity that machine should present.

In Claude Managed Agents (beta on Claude Platform on AWS), the environment worker for a self-hosted sandbox has two options. It can authenticate with AWS IAM, using SigV4, or with an API key generated in the AWS Console. An environment key created in the Claude Console is not an option, because those keys don't work on this platform.

The IAM principal the worker runs as needs the `AnthropicSelfHostedEnvironmentAccess` managed policy, plus the AWS STS actions `sts:GetWebIdentityToken` and `sts:TagGetWebIdentityToken`, granted in a policy the studio writes itself.